Under 24 hours is how long a campaign-optimization cycle took on certain client accounts once Claude-based agents joined the work, compared with 5 to 7 working days before. The figure applies to accounts running a hybrid agent model, in which agents flag anomalies and propose actions while a human team handles review, approval and execution. It comes from Anthropic's customer case study of JAKALA, the Milan-headquartered data and AI company whose production agents are built on the Claude Agent SDK.